A manufacturing company's MCP tunnel in Claude Enterprise reaches a parts-catalog server. While changing the tunnel's certificate option, the team finds that the old install must be removed before the replacement is set up. The replacement needs a certificate authority (CA) that isn't on the tunnel yet, another install uses the tunnel's second CA, and only added hosts share the old install's CA. One extra machine was added from the old install, and the team is unsure what to take down first.

Added hosts go first. The team removes any added hosts of the first install, then removes the first install using its own name and directory. During that removal, an Owner revokes its CA if nothing else uses it. The removed host returns after the second install passes the setup page's tool call test.